**Enterprise Data Controls and the storage bucket**

Enterprise Data Controls, used by itself on Claude Platform, doesn't require a company to have its own storage bucket. It shares one set of terms with Enterprise Frontier Safeguards (EFS, in beta), but the two paths differ once the Claude Console's **Programs** page shows **Configure** and access is granted. A company that uses EFS continues to the next setup step, which is adding cloud resources.